An email invitation is one way to join a Claude Console organization. It may be sent by an Admin or by an existing member of the organization. It exists alongside organization discovery, the feature that lets people find and join their company's organization when they sign up with a business email address, and alongside Admin invitation, where an Admin adds someone directly from the Members page.